Anthropic's webinar "Building your first workflow with Cowork" includes a topic called "Permissions, demystified." It deals with the moments when Cowork requests a permission from the user. The segment explains what Cowork is asking for in such a request and what the user should look for before approving it.